**Telling a server which folder to work in**

Aisha, a research assistant, is writing a small tool server that indexes interview transcripts. It has to know which directory to read, and a colleague suggests the client feature that his older server used for this.

That feature is roots in the Model Context Protocol (MCP). Roots were deprecated as of protocol version `2026-07-28` and are scheduled for removal. New implementations should pass directories or files in one of three ways: tool parameters, resource URIs or server configuration.

Because researchers name the project folder in conversation, Aisha defines her own tool with a directory parameter. The name and arguments in the `params` of a `tools/call` request then look like this:

```json
{
  "name": "indexTranscripts",
  "arguments": { "directory": "/projects/housing-study" }
}
```

If the server always read one fixed folder, she could set that path in the server's configuration instead.